Zingage, the Claude-powered agent platform for home care, operates inside an agency's electronic medical record (EMR). It reads caregiver profiles, writes shift notes, updates schedules, and posts visit documentation directly in the systems agencies already use. According to Anthropic's case study, every action happens natively in the EMR, so it is immediately visible to the agency's existing workflows and audit systems, with no synchronization layer to introduce errors or delays.